**Am I right that the DataCamp plugin for Claude has separate tools for archiving a group assignment and deleting one?**

Yes, they are two distinct entries in the tool list of the DataCamp plugin in the Claude marketplace: `archive_group_assignment` and `delete_group_assignment`. Two more tools deal with group assignments as well. One is `create_group_assignment`, for making an assignment, and the other is `add_member_to_group_assignment`, for adding a member to one. Managing assignments belongs to the plugin's team admin features, which the listing says are unlocked when you authenticate.